**Architecture decision record: two services that write their own tool loop**

**Context.** Our platform has several services that give Claude tools through the Claude API. Most use the SDK tool runner, a beta helper that runs requested tools and manages the request/response cycle. Two new services were assessed: an inventory checker written in Rust, and a video rendering assistant written in TypeScript, whose render tool is slow.

**Decision.** Both services handle tool calls with a loop that we write, for different reasons.

**Inventory checker.** The Rust SDK has no tool runner. The manual loop is the way a Rust application deals with Claude's tool calls.

**Rendering assistant.** The product goal is for Claude to keep working while a render is in progress. The Messages API provides this through a feature named async tools. The TypeScript SDK does have a tool runner, but the runner doesn't support async tools, and with it Claude waits for every tool's result.

**Alternatives rejected.**

- *Declare the render function as async.* The shared word is misleading. An async function in application code has no connection with the async tools feature of the Messages API.
- *Have the tool report that the render is still running.* A tool function under the runner can't return a result with that meaning.
- *Let the runner deal with the wait tool.* The wait tool is part of the async tools feature. The runner answers a call to it with the error it gives for any unknown tool, such as `Error: Tool 'wait' not found`.

**Consequences.** These two services take on the handling of tool calls, tool results and conversation state that the runner would otherwise manage.